Before starting a PDF feature for a ferry operator's timetable site, a freelancer checks the project's dependencies and sees that the Anthropic Ruby SDK is pinned to a version below 1.64.0. She wants to upload timetables for Claude to read, and she would prefer not to send any beta header.

The Claude Files API is out of beta and is reached through `client.files` with no beta header. That usage requires version 1.64.0 or later of the Anthropic Ruby SDK, so raising the pin is her first step. After the upgrade, the upload is a plain call:

```ruby
require "pathname"

file = client.files.upload(
  file: Anthropic::FilePart.new(Pathname("timetable.pdf"), content_type: "application/pdf")
)
```

The same `client.files` object also provides `download`, `list`, `retrieve_metadata` and `delete`.